**Q: My guess is that when the process-optimization skill in Anthropic's Operations plugin redesigns a workflow, it calls for adding gates to keep control. True?**

That guess has it backwards. The skill's "Design Future State" step, where the improved process is drawn up, says "Add checkpoints (not gates)". It is the last of five instructions that Claude is given for the redesign. The other four are to eliminate unnecessary steps, automate where possible, reduce handoffs, and parallelize independent steps, which means running steps side by side when they do not depend on one another. This design work is the third of the skill's four steps, after mapping the process and identifying waste.